A developer working in the Claude Console may find that downloading or deleting files on the Files page is unavailable. For Claude Managed Agents, the same person may be unable to open or start sessions, open memory stores, or manage deployments. These limits, which apply to the Console interface and not to the API, belong to the Workspace Limited Developer role, which appears in the Admin API as `workspace_restricted_developer`.